A comparison of workflows with agents appears near the end of Claude Academy's "Claude with Google Cloud's Vertex AI" course, in a lesson titled "Workflows vs agents". Leading up to it are lessons on parallelization, chaining and routing as workflow types, on agents and tools, and on environment inspection. These topics make up the course's "Agents and workflows" module.